Cowork scheduled tasks and Claude Code cloud scheduled tasks cannot be enumerated through the Compliance API, because no endpoint lists an organization's tasks of either kind. The Activity Feed, the API's log of organization events, also has no record of a user creating, editing, or deleting such a task. Removal has a further effect: when a scheduled task is deleted, the sessions that its runs started are deleted along with it.